A project tag is a label that a Claude Enterprise organization places on a claude.ai project. It has two parts: a tag key, for instance `cost_code`, and a value, for instance `CC-4410`. Tags can be set in claude.ai itself or through the Admin API. Once projects are tagged, the beta project tag reports of the Usage and Cost Analytics API can group usage and cost by the tag's values.